**Document ID and creation time in the Compliance API project document response**

*Question:* Quick one: after fetching a project document through the Claude Compliance API, how do I tell which document I got back and when it was made?

*Answer:* Look at `id` and `created_at` in the response from `GET /v1/compliance/apps/projects/documents/{document_id}`. The `id` field is a string with the project document's tagged identifier, for example `claude_proj_doc_01Qr8StUvWxYzAbCdEfGhJjK`. The `created_at` field is the document's creation timestamp, given as a string in date-time format, for example `2025-03-12T18:22:41.123456Z`:

```json
{
  "id": "claude_proj_doc_01Qr8StUvWxYzAbCdEfGhJjK",
  "created_at": "2025-03-12T18:22:41.123456Z"
}
```

Parse `created_at` as a date-time string rather than as a number.